A two-step worker at a podcast network lists cloud agent sessions in the morning and downloads their messages in the evening. Some evenings, an ID from the morning list returns 404, and a fresh listing no longer contains it. The developer expected a tombstone entry like the ones that deleted chats leave.

The worker uses the remote session endpoints of the Compliance API on Claude Platform, which cover sessions in the cloud for Claude Enterprise. Deleted remote sessions are not listed, and the messages endpoint returns 404 for them. Chats that users delete in claude.ai behave differently: they stay listed with `deleted_at` populated.

The worker can treat a 404 on a previously listed session that has also left the listing as consistent with deletion. To keep transcripts, it should fetch and archive messages as it ingests each session, because the API cannot return content that has already been deleted.